Priya manages the laptops at a logistics firm whose staff run Claude Desktop as a third-party deployment, meaning that its models come through an outside provider such as Amazon Bedrock. Analysts have heard that newer models are out and keep asking when they can pick one, but some laptops haven't had an app update in weeks.

The release she needs is Claude Desktop v19.39161.7, dated 2026-12-21. It added support for two models, Claude Opus 5.6 and Claude Sonnet 5.6. The order of steps matters for her fleet: on third-party deployments, Claude Sonnet 5.6 works best with this version, so the release advised updating before people choose it. Priya therefore rolls v19.39161.7 out to the laptops first and only then tells the analysts that they can select Claude Sonnet 5.6.